The contact-research skill is one part of the Common Room plugin, a partner-built plugin in Anthropic's knowledge-work-plugins repository on GitHub. It researches a specific person using Common Room data, and its reach includes people who are not yet in the user's workspace. Its description lists the requests that trigger it: "who is [name]", "look up [email]", "research [contact]", "is [name] a warm lead" and "what does [email] do". Any other contact-level question triggers it as well.